A seller has three customer calls tomorrow morning and a pipeline meeting after lunch. She needs background on each company, a look at her open deals, and notes written back into her customer relationship management (CRM) system afterward. She wonders whether Claude can help with work that lives in Salesforce.

Anthropic's answer is the Salesforce in Claude plugin, introduced in an article titled "Bringing Salesforce into Claude." With the plugin, sellers can do four things: research companies, prep for calls, review pipeline and draft CRM updates. Her day maps onto those four tasks. She can research the three companies and prepare for each call, review her pipeline before the meeting, and have the CRM updates drafted once the conversations are over.